A recipe app's developer plans to move from Claude Opus 4.6 to Claude Fable 5.2. She has heard that prompts grow by roughly 30 percent and wants the real figure for her own ingredient lists.

Claude's token counting endpoint counts under the tokenizer of whichever `model` the request names. Counting an identical request once with the current model and once with the target model isolates the difference. In Python:

```python
client = anthropic.Anthropic()
messages = [{"role": "user", "content": "Scale this recipe to 8 servings: 2 eggs, 1 cup flour."}]

for model in ["claude-opus-4-6", "claude-fable-5-2"]:
    response = client.messages.count_tokens(model=model, messages=messages)
    print(model, response.json())
```

She then compares the two `input_tokens` values. Measuring is worthwhile because the exact increase over models before Claude Opus 4.7 depends on the content, so her prompts may land above or below the rough figure.